To keep a terminal's own copy-on-select behavior while Claude Code uses fullscreen rendering, switch off Claude Code's mouse tracking. You can go on scrolling with the `PgUp` and `PgDn` keys afterward. The switch is the environment variable `CLAUDE_CODE_DISABLE_MOUSE` set to `1`, and placing it under `env` in `~/.claude/settings.json` applies it every time `claude` runs:

```json
{
  "env": {
    "CLAUDE_CODE_DISABLE_MOUSE": "1"
  }
}
```